A proof almost always contains exactly one genuinely clever step, according to Anthropic's math-olympiad skill, and setting that step apart makes the rest look plainly routine. The skill therefore asks the subagent that presents a verified proof to isolate it. The write-up opens with the main statement, follows with the single idea behind the argument, and leaves the details for last. This rule sits under the heading "Order" in the skill's Presentation Pass Prompt.